A data engineer has a slow setup script that should run only for brand-new Claude Code sessions, and a short reminder that should come back after the conversation is wiped or compacted.

Both belong to the `SessionStart` hook event, and the matcher separates them. A matcher is the value that determines whether a hook runs when its event fires. For `SessionStart` it corresponds to how the session was initiated:

| Matcher | Fires for |
| :- | :- |
| `startup` | a new session |
| `resume` | `--resume`, `--continue`, or `/resume` |
| `clear` | `/clear` |
| `compact` | auto or manual compaction |
| `fork` | a new session forked from an existing one |

She gives the setup script the `startup` matcher and attaches the reminder to `clear` and `compact`. Sessions reopened with `--continue` fall under `resume`, so the setup script skips them.